The Claude Security plugin's sample workflows for Amazon Bedrock and Microsoft Foundry put the same `if:` condition on their cloud sign-in steps, `aws-actions/configure-aws-credentials@v4` and `azure/login@v2`:

```yaml
        if: github.event.pull_request.head.repo.full_name == github.repository || !github.event.pull_request
```

The first half is true when a pull request's head repository is the workflow's own repository. The second half is true when the event is not a pull request. In any other case the sign-in step does not run.